The Visual Studio Marketplace and the Open VSX Registry are the two extension marketplaces to which Anthropic submits its Claude Code extension for publication. Anthropic's part is submitting the extension. The marketplaces themselves are third-party software, and Anthropic doesn't endorse them, maintain them, or audit them.